# Briefing: Pyvar Arch Data Ingestion

Pyvar Arch Data Ingestion is a plugin with an entry in the Claude plugin marketplace, the part of claude.com where plugins are listed. Its page is at https://claude.com/marketplace/plugins/pyvar-arch-data-ingestion.

**Status.** The listing marks the plugin with the label "Anthropic verified".

**Description.** One line on the listing summarizes the plugin: "Arch: Polars lazy scan, PyArrow, Parquet, Arrow IPC, schema validation". The line opens with the prefix "Arch:", the same word that appears in the middle of the plugin's name, and then names five topics.

**Topics, in the order that the listing gives them:**

1. Polars lazy scan
2. PyArrow
3. Parquet
4. Arrow IPC
5. Schema validation

These five items are the listing's own account of what the plugin covers. Polars lazy scan comes first and schema validation comes last, with PyArrow, Parquet and Arrow IPC between them.

**Further link.** The marketplace page also has a "Plugin source" entry, which carries a link labeled "View source".